A freelance search consultant researches keywords and results pages for small law firms. Before adding anything new to Claude, she wants to know how much of a plugin's toolset points at Google.

Botify MCP, a plugin in the Claude marketplace that brings Botify search data into Claude, lists 24 tools in total. Seven of them have names that begin with `google_`:

```
google_ads_keyword_suggestions
google_ai_mode
google_knowledge_graph
google_people_also_ask
google_serp
google_trends
google_url_inspection
```

The listing at https://claude.com/marketplace/plugins/botify-mcp gives these tools by name only, without a description of each one. The other 17 tools are five whose names start with `html_`, four whose names start with `batch_`, and eight more such as `calculator` and `knowledge`. If the Google group suits her research, she adds the plugin with the "Add to Claude" link on that page.